"Who touched the settings?" is the message a Slack alerting tool at a fintech startup posts whenever today's security check differs from yesterday's. Twice now the admins have searched for a culprit and found that nobody edited anything in their Claude Enterprise organization.

The tool compares responses from the Compliance API Security posture endpoint, `GET /v1/compliance/organizations/{organization_id}/security_posture`, which evaluates security controls each time it is called. A result from this endpoint can change with no setting changed. Two examples are an end date arriving and Anthropic changing a recommended value.

The alert should report that a result changed, without claiming that someone edited a setting. Including the old and new `status`, `current_value`, `desired_state` and `attestation` for the control's `id` gives admins the material to see what moved between the two responses.